Workout Tracker is one of the Python examples in the `agent/` folder of the Claude Agent SDK Excel Demo, Anthropic's spreadsheet sample for local development. It creates a fitness log that has automatic summary statistics and multiple sheets. The script is run from inside `agent/` once the Python environment there has been set up, which requires Python 3.9+.

```bash
python create_workout_tracker.py
```